Darius runs the outbound proxy for a university research department. A graduate student forwards him this error from Claude Code, adding that it shows up whenever Claude tries to read an artifact:

```text
artifact content fetch failed (proxy refused the connection: HTTP 403)
```

The student did the right thing by sending it on, because the fix for a 403 is to ask whoever operates the proxy. Claude Code gets artifact content from `*.frame.claudeusercontent.com` and, when `HTTPS_PROXY` or a related variable is set, asks the proxy to tunnel to that host. A 403 is the proxy declining to build that tunnel. It differs from a 407, which signals missing credentials. Darius resolves it by allowing `*.frame.claudeusercontent.com` on the proxy, a host that Claude Code's network access requirements list.